Prompt caching on the Claude API bills earlier turns of a conversation at the cache read rate, and that includes the thinking from those turns. This lowers the cost of reasoning that is carried forward as input. The cache read price differs by model. For the cache to keep matching, the thinking settings have to remain the same from one request to the next.